**Recording content in Anthropic C# SDK traces**

*Okay, so I've got OpenTelemetry spans coming out of the Anthropic C# SDK, which is great for debugging. I'd love for the traces of my Claude API calls to record content too. Is there a switch for that somewhere?*

There is, and you set it on the client. When you construct `AnthropicClient`, give its `OpenTelemetry` option a `Traces` object whose `ContentMode` is `OpenTelemetryContentMode.Content`:

```csharp
using Anthropic;
using Anthropic.Core;   // OpenTelemetryContentMode

AnthropicClient client = new()
{
    OpenTelemetry = new() { Traces = new() { ContentMode = OpenTelemetryContentMode.Content } },
};
```

The nesting has three levels: `OpenTelemetry`, then `Traces`, then `ContentMode`. Keep your tracer provider in place as well, because the SDK's spans go to providers that add `com.anthropic.sdk.csharp*` with `AddSource`.